**Q: What does the "audit" stage of a Claude cost-reduction search cover? Only the prompt text?**

It has two parts. The first is the prompt itself: run the `prompt-audit` procedure on it to deal with dated content. The second is the request configuration: check the parameters your app sends against the current Claude API surface. Skipping the second part is risky. In one measured migration, a thinking configuration in a dated budget-tokens shape was rejected on every current Claude model, while another legacy form ran fine and quietly inflated cost. Complete both parts before you record any eval measurement you plan to keep, including the comparison of models and effort levels.